# The Last Three Phases of an Initiation Report: A Timeline

The initiating-coverage skill, in the equity-research plugin of Anthropic's anthropics/financial-services repository, ends with Task 5 (Report Assembly), in which Claude builds the final Word document. After the financial analysis (Phase C) and the valuation (Phase D) are in place, three phases remain.

**Phase E: appendices, pages 41-50.** Claude adds two level-1 headings. "Data Sources & References" lists every source used in the report, sorted into five groups: SEC filings (10-K, 10-Q, DEF 14A and 8-K, with EDGAR links), earnings calls (with transcript links), company materials such as investor presentations and press releases, industry reports from Gartner, Forrester and others, and news articles. Each entry carries a date, and the skill marks it as critical that URLs are clickable hyperlinks, not plain text. "Additional Tables" then collects extended financial projections, detailed assumptions tables and any supporting tables that didn't fit in the main body.

**Phase F: Page 1.** The Investment Summary is the first page a reader sees, but the skill has Claude write it at this point, after all analysis is complete, with bullets that synthesize the entire report. The page opens with an "INITIATING COVERAGE" header and a thesis-focused title rather than a generic one. It also holds a complete rating box, a stock price chart labelled Figure 1, a financial summary table whose years are marked "A" for actual and "E" for estimate, and 3-4 detailed bullets. Every bullet uses the ■ character and pairs a bold header with 3-5 sentences.

**Phase G: navigation.** Last, Claude auto-generates the table of contents and puts page numbers on all pages.